Two parts of a cloud session can't be retrieved directly when a Claude Enterprise chat continues there. One is the set of files that Claude keeps in the session and never gives the user, script intermediates for example: no Compliance API endpoint downloads them. The other is a list of attempted network connections, since network activity shows only in the tool calls and results that endpoints return. Expect these gaps in Get chat messages, whose `files` and `generated_files` arrays omit such session-only files.